A Ruby ticketing app reaches Claude through a company gateway at an `http` address that redirects to `https` on the same host. Once the team upgrades the Anthropic Ruby SDK, requests arrive at the `https` address with no API key.

Two behaviors combine here. The Ruby SDK drops the `Authorization` header when it follows a redirect to another origin, and a redirect from `http` to `https` on the same host counts as one. Separately, the SDK for Claude API version `2026-10-21` sends the key as `Authorization: Bearer <key>` instead of in `X-Api-Key`. Because the key now lives in that header, it is dropped on such redirects too.

This covers keys given to `Anthropic::Client` through `api_key:` or `ANTHROPIC_API_KEY`. The team can address the gateway by its final `https` URL so that the request is never redirected.